**One file per workflow, chosen by task**

Pushing workflows into separate files is a suggestion for authors of Agent Skills on Claude Platform, and it applies when workflows have become large or complicated, with many steps. The move has two parts. The steps go into their own files, and the Skill tells Claude to read whichever file suits the current task. This fits how Skills load: Claude reads `SKILL.md`, the main instruction file, when the Skill becomes relevant, and opens additional files only as needed.